**Q: Two minutes is the wrong cutoff for me. How do I change when Claude Code backgrounds MCP tool calls, or disable it?**

Set `CLAUDE_CODE_MCP_AUTO_BACKGROUND_MS` to the threshold you want, in milliseconds. For five minutes:

```bash
CLAUDE_CODE_MCP_AUTO_BACKGROUND_MS=300000 claude
```

A value of `0` turns automatic backgrounding of MCP tool calls off. If you lower the threshold, calls made from code in Code Mode still wait up to ten minutes before moving to the background.

A broader switch also exists. Setting `CLAUDE_CODE_DISABLE_BACKGROUND_TASKS` to `1` turns off MCP call backgrounding together with background commands:

```bash
CLAUDE_CODE_DISABLE_BACKGROUND_TASKS=1 claude
```